The backend of a recipe-suggestion app runs on Azure Functions, and every attempt to get Claude credentials ends in a `401` `authentication_error` reading `Authentication failed`. The developer keeps adding log lines, but the response never names a cause.

That response is what the Claude API returns when Workload Identity Federation rejects a Microsoft Entra token at `POST /v1/oauth/token`, and it is opaque. The deny reason is shown in the Claude Console, on the authentication history page at `platform.claude.com/keys/workload-identity?tab=history`.

After reading the reason there, the developer decodes the Entra token and compares it with the Anthropic configuration for the four most common Azure-side causes:

- Issuer: the registered `issuer_url` against the token's `iss`.
- Lifetime: `max_jwt_lifetime_seconds` against the gap between `iat` and `exp`.
- Audience: the federation rule's `audience` against `aud`.
- Claim names: every claim the rule matches must be present in the token.